# Before and After: Nonprofit Feedback and the Claude for Nonprofits Skills

Anthropic says that Claude for Nonprofits, its offering for nonprofit organizations, was designed in collaboration with nonprofits. The offering is presented as a way to fund a mission, change how an organization runs, and build new tools or services for a community. Two testimonials describe the collaboration from the nonprofit side.

**The first version.** A global nonprofit said that it tested every skill and gave Anthropic candid feedback. One of its criticisms was that the first version assumed a small US charity.

**The next version.** The same organization reported that the following version handled a job posting for a role in Bogotá "with Colombia's context in mind." It said that seeing its input reflected so quickly matters to a global organization.

**Where job posts fit now.** Job postings belong to the hiring skills in the Claude for Nonprofits plugin, which Anthropic lists under "Build the team behind the mission." Besides the job post, those skills can write an interview guide and a scoring rubric, plan onboarding for a new hire, and answer staff questions from the organization's own handbook.

**A second account.** Best Friends said that it was part of Anthropic's design partner circle, which gave it the chance to help shape tools around real nonprofit challenges. Its representative was impressed by how quickly Anthropic incorporated feedback and translated it into practical improvements that can help organizations increase their impact.